**Code review: MCP task status response for Claude Code**

The change under review belongs to an MCP server that answers Claude Code's `tools/call` with a task and then reports progress through `tasks/get`. Its export job runs for up to 10 minutes, and results are stored for one hour. The proposed status response:

```json
{
  "resultType": "complete",
  "taskId": "export-41b7",
  "status": "working",
  "createdAt": "2026-10-22T14:03:07Z",
  "lastUpdatedAt": "2026-10-22T14:05:00Z",
  "ttlMs": 600000,
  "pollIntervalMs": 60000
}
```

**`ttlMs` is too small.** It covers only the run time. The field states how long the server keeps the task, and the clock starts at the task's creation. Add the longest run to the retention period: 70 minutes, so `4200000`. By the same arithmetic, a 30-minute job with an hour of retention sends `5400000`. Use `null` only if tasks are kept with no time limit.

**`pollIntervalMs` is too large.** Cloud sessions and claude.ai chats can honor a value above 30000 exactly as sent, which delays the result. A job longer than a minute should send between 10000 and 30000, which keeps status checks few. The 2000 setting suits shorter jobs, where Claude should see the result quickly.

**Going very low or dropping the field is not the fix.** For a new task in those cloud environments, values from 1000 to 30000 are followed, a smaller one can be raised to 1000, and an omitted field means gaps of at most 10 seconds. Checks may also slow with age, to every 10 seconds at one minute and every 30 seconds after 10 minutes.

**Apply the fix in both places.** Both millisecond fields go in the `tools/call` answer as well as the `tasks/get` responses.